**Worked example: from three documents to a running NDA review Project in Claude**

In the Claude Academy NDA review example, a firm reviewing about 30 NDAs a week uploaded its NDA playbook, its standard mutual NDA template and its list of unacceptable terms. Claude analyzed them and returned two files.

The first was the NDA Review Standards Guide, a 7-page Word document. It set out voice and tone principles, the comment structure, severity indicator definitions, a standard terms reference, tables of unacceptable terms organized by Critical and High risk, escalation triggers and a quality standards checklist.

The second was a Markdown file of project instructions, ready to paste. Those instructions direct Claude to consult the Standards Guide on every review and to build each comment in three parts: identify the issue, state the risk level, and give a recommendation with alternative language. They also require correct severity indicators, explicit flags for escalation triggers, and a pass through the quality checklist before delivery.

Each file has its own place in the Project:

1. Create a new Project in Claude.
2. Upload the Standards Guide to Project knowledge.
3. Paste the Markdown file's text into the custom instructions field.
4. Optionally, add the standard mutual NDA template for comparison reference.

A first review request inside the Project can read:

> Here's an NDA we received yesterday from a potential vendor. Review it against our standards guide and flag any deviations.

Legal documents typically stay in .docx for redlining and collaboration. Claude can analyze a Word document and produce its output in the same format, so the deliverable enters the existing workflow without conversion.